After asking an inventory agent to send ten alerts, a store analyst wants to know that they went out, without scrolling through all ten messages again in the chat. The notify-templates skill in the StockPilot workshop (anthropics/cwc-workshops) defines what Claude's final response should contain after a batch.

It has two parts. The first is a brief confirmation, for which the skill gives this example: "✓ 10 alerts sent to ops — see outbox". The second is a compact table with three things per row: SKU, on-hand quantity and days of cover.

The skill tells Claude not to echo the full alert text in the reply, and the reason it gives is that the text is already in the outbox. The outbox is the file `/mnt/user/sinks/outbox.jsonl`, to which each notification is appended, so the analyst can read the complete wording there.